# Worked example: a refusal while two scripts are open

A Claude Managed Agents session uses async tools (beta, header `managed-agents-2026-04-01`), so its tool calls come from scripts that the agent started. On the primary thread, script A is computing and script B has a custom tool call that waits for your result. The turn then stops on a refusal that gives no category and no explanation.

1. **While A works,** nothing reports the refusal, because only an idle event can. If A makes a new call, that call fails and has no event. New calls keep failing until the agent gives a response that isn't a refusal.
2. **When A ends,** only B's call remains, and the thread goes idle with `requires_action`. This event reports the refusal in `stop_details` (`stopDetails` in Java and PHP, `StopDetails` in C# and Go), even though there was no category or explanation.
3. **If further idle events come** before the next model request, they can repeat the same refusal. Count it once.
4. **After you answer B's call or send a message,** the agent can continue. At a stop other than the budget, no idle event after `requires_action` carries the stop's own reason. On a subagent's thread, that situation also doesn't terminate the thread.

Two variations change what you observe. Suppose you send a message during step 1. The scripts stay open, the agent can read the message before they end, and if it reads the message first, no event ever reports the refusal.

Suppose instead that B doesn't exist, so no script is open once A ends. The idle event can then have `end_turn`, and its `stop_details` mentions a refusal only when the refusal gave a category or an explanation. This example's refusal gave neither, so such an event would omit it.